Which tools does the Zoho Payroll MCP connector for Claude come with?

Four tools appear on the Zoho Payroll connector's page in Claude's marketplace:

```
ZohoMCP_executeTool
ZohoMCP_getFeatures
ZohoMCP_getSchema
ZohoMCP_listTools
```

All four names begin with the prefix `ZohoMCP_`, and none of them mentions a particular payroll item such as a pay run or a payslip. These are the listed tools of a connector that, according to Zoho Payroll's marketplace listing, enables AI assistants to manage payroll processing and employee compensation using natural language.